**`gid` and `me` in the Asana REST API**

A `gid` is the string identifier by which Asana API resources are referenced. Names do not serve as references, and the legacy numeric `id` is gone. The asana-api skill in Anthropic's claude-tag-plugins repository says to resolve names to gids through the list endpoints for workspaces, projects, users and tags before referencing them. Most user-valued parameters also accept the literal `me`, which stands for the authenticated user:

```
assignee=me
assignee.any=me
```